For years Kenji has copied terminal output with tmux copy mode and searched it with `Cmd+f`. He wants his Claude Code conversation to sit in the terminal's own scrollback so both habits keep working.

Claude Code can draw in fullscreen rendering or with the classic main-screen renderer, and the classic one leaves the conversation in native scrollback. Setting `CLAUDE_CODE_DISABLE_ALTERNATE_SCREEN` to `1` disables fullscreen rendering and selects the classic renderer:

```bash
export CLAUDE_CODE_DISABLE_ALTERNATE_SCREEN=1
claude
```

Typing `/tui default` is another way to make the switch. The variable wins over both `CLAUDE_CODE_NO_FLICKER` and the `tui` setting, so Kenji need not hunt those down. One exception remains: a background session that he opens from agent view always appears in fullscreen rendering, whatever the variable says.